**Q: I don't want my update to a Managed Agents memory on Bedrock to go through blindly. Can I make it conditional, and what happens if the condition isn't met?**

Yes. The Update a Memory endpoint (`POST /anthropic/v1/memory_stores/{memory_store_id}/memories/{memory_id}`) in the beta Managed Agents memory store API on Amazon Bedrock has an optional body parameter named `precondition`, of type `BetaManagedAgentsPrecondition`. It states a condition that the memory must meet for the update to apply. When the condition fails, the request fails with HTTP status 409, so your client should handle that status whenever it sends a `precondition`.

The check is opt-in. A request body without `precondition`, such as one containing only `content` or `path`, updates the memory unconditionally.